`null` on a `fallbacks` entry has a meaning under the Claude API's `server-side-fallback-2026-07-01` beta. For `thinking`, `speed`, effort and task budget, it skips the request's value, so the attempt gets the fallback model's default. For `max_tokens`, it counts as not set.

```json
{"fallbacks": [{"model": "<permitted fallback model>", "thinking": null}]}
```

A client library that sends unset fields as `null` therefore clears these settings on every entry. The SDK leaves unset fields out.